Ngozi is writing an onboarding guide for analysts at a property management firm. One page covers a Claude plugin the team has adopted, and she wants to list the tools whose names refer to files and folders, so that new hires recognize them.

The plugin is Prophecy DataGPT, from Prophecy, and its marketplace listing shows a family of ten tools that share the word "databox" in their names:

- `prophecy_databox`
- `prophecy_databox_copy`
- `prophecy_databox_create_folder`
- `prophecy_databox_delete`
- `prophecy_databox_download_file`
- `prophecy_databox_list`
- `prophecy_databox_move`
- `prophecy_databox_preview_file`
- `prophecy_databox_search`
- `prophecy_databox_upload_file`

One tool is named `prophecy_databox` alone, and the other nine add a suffix to that name. Three suffixes end in `_file` (download, preview and upload), one creates the name `prophecy_databox_create_folder`, and the remaining five are copy, delete, list, move and search.